Webflow includes three built-in features aimed at driving conversion: analytics, conversion optimization, and visibility into Answer Engine Optimization, abbreviated AEO. According to its Claude Marketplace listing, these features let users know which pages to fix in order to turn more visitors into leads. The listing places all three under the heading "Drive conversion."